Every time a monitoring alert fires, Tomasz copies its text and pastes it into the Claude Code session on his workstation. He would like alerts to land there without him.

Channels do this. A channel is an MCP server that pushes messages from non-Claude sources into the local session he already has running. Nothing spawns in the cloud, and nothing waits to be polled. He installs a channel as a plugin and opts it in for the session with the `--channels` flag; an entry in `.mcp.json` alone does not push channel messages.

Events arrive only while the session is open, so for overnight alerts Tomasz runs Claude in a background process or persistent terminal. Channels are a research preview requiring claude.ai or Console API key authentication. They are unavailable on Amazon Bedrock, Google Cloud's Agent Platform, and Microsoft Foundry, and Team and Enterprise organizations must enable them.